**Q: What should I actually type so Claude Cowork gives me tight exec variance slides and not padding?**

Name each part of the output. Here is a prompt that does so:

```
Build the three exec slides from the March variance workbook: a headline page with result vs plan, a drivers page with top movers above our materiality threshold and the known one-timers called out, and an outlook page with what carries into Q2. Match last quarter's deck layout and write the .pptx to the close folder.
```

Headline, drivers and outlook is the structure a CFO expects, and stating it avoids a fourth slide of filler. Calling out one-timers separates non-recurring items on the drivers page, which anticipates the question leadership asks first.